Finding out which settings level a Slack workspace's value comes from is a matter of reading `sources`, which reports that level for every setting in `settings`. Slack's own identifier for the workspace is found in `slack`. The setup time, whatever route was used to set the workspace up, is in `created_at`, which stays fixed while `id` stays the same. Together with `updated_at`, these make up the four read-only attributes of the Anthropic Terraform provider's `anthropic_beta_claude_tag_slack_workspace` resource.